# Review: A Teammate's Proposed Claude Code Setup Notes

**Proposed text:**

> New Claude Code sessions always start in Manual mode. Switch to Accept edits, since it only touches file contents and asks before every command. Better still, skip permissions to go faster.

**Comment 1: the starting mode.** "Always" is wrong. Claude Code offers several permission modes (Manual, Accept edits, Plan mode and Auto mode), and the one a fresh session begins in varies with the Claude Code version and the user's settings. The note should not promise a particular one.

**Comment 2: the scope of Accept edits.** This mode does edit files without asking, but it also runs common filesystem commands unprompted. Commands like these would go through with no approval step:

```
mkdir archive
mv notes.txt archive/
rm draft.txt
```

Approval remains necessary for other commands. Readers should know that a deletion with `rm` falls in the unprompted group.

**Comment 3: skipping permissions.** Permission behavior can be configured in the settings file, so the note may point people there. It needs a warning, though. Giving Claude Code free rein to run commands means that a mistake could be harder to catch before it happens.

**Suggested replacement:**

> The mode your Claude Code session starts in depends on your version and settings. Accept edits applies file edits and runs commands like `mkdir`, `mv` and `rm` without asking; other commands still need your approval. Permissions are configurable in your settings file. Be cautious about skipping them.